The roles that a Claude API Workspace Member object can report outnumber the roles that can be granted when creating the member. A request to the beta Create Workspace Member endpoint is limited to `"workspace_admin"`, `"workspace_developer"`, `"workspace_restricted_developer"` and `"workspace_user"`. On the response side, the `workspace_role` field of `BetaWorkspaceMember` allows those four and also `"workspace_billing"`. That five-value response type is named `BetaWorkspaceRole`.